Priya runs a small tutoring company and sent a pile of practice questions to Claude overnight. In the morning she has only an ID string in her log. She wants to know whether the job finished, when it finished and when it expires, before her script reads any answers.

She used the Message Batches API, which processes many Messages requests asynchronously at a 50% cost reduction. In the Anthropic Python SDK, `client.beta.messages.batches.retrieve(batch_id)` returns a batch object with `id`, `processing_status`, `created_at`, `ended_at` and `expires_at`. The Claude Cookbook batch processing example, published October 8, 2024, prints these fields as a summary before it touches results:

```python
import anthropic

client = anthropic.Anthropic()
batch = client.beta.messages.batches.retrieve(batch_id)
print(f"Batch {batch.id} Summary:")
print(f"Status: {batch.processing_status}")
print(f"Created: {batch.created_at}")
print(f"Ended: {batch.ended_at}")
print(f"Expires: {batch.expires_at}")
```

In that example's output, `ended_at` was `None` while the status was `in_progress`.